Option A of the "Picking the Right Model" live exercise at Code with Claude is for people who brought their own eval. They copy `.claude/skills/eval-audit-and-sweep/` into the eval's repo, or launch Claude Code from the workshop folder and `--add-dir` the eval. Then they paste this prompt:

> Use the eval-audit-and-sweep skill on this repo. Skip the audit and go straight to the sweep. Find the eval entrypoint, patch in the thinking and effort knobs, confirm the model list and trial count with me, then run the full grid and generate the plots.